Elena's team has a hook that collects test output after each shell command in Claude Desktop Code sessions. Sometimes it comes back empty, usually when a developer typed a message during a long test run.

For third-party (3P) deployments, Claude Desktop v20.24353.0 (2027-01-05) changed `PostToolUse` hooks on Bash, the hooks that follow a Bash tool call. If the user writes while a command runs, the hook can run before the command ends, and it gets no output.

Setting `CLAUDE_CODE_DISABLE_BACKGROUND_TASKS` to `1` in Claude Code's managed settings prevents this. The price is that commands and subagents stay in the foreground. If this is the organization's first managed setting, Elena follows the guide "Add a key to Claude Code managed settings" in the docs, because it can turn off other policies.